**Q: If the ip-legal plugin rates an incoming cease-and-desist as "weak," that's its verdict on the merits, right?**

No. The triage memo written by the cease-desist skill in Anthropic's claude-for-legal ip-legal plugin does give the incoming claim one of four ratings: substantial, debatable, weak or frivolous. The template labels that rating a "structured read for routing, not a merit opinion" and tags it `[SME VERIFY]`, which flags it for verification by a subject-matter expert. The line reads:

```markdown
**Triage rating:** [substantial / debatable / weak / frivolous] — *structured read for routing, not a merit opinion; `[SME VERIFY]`*
```

The skill also states that it does not decide merit definitively on the receive side and that a formal merit opinion lives with counsel.